**The `api_key_ids[]` filter in Get Cost By Dimension**

`api_key_ids[]` restricts the Claude API's beta endpoint `GET /v1/organizations/analytics/cost` to usage authenticated by specific API keys, given as tagged IDs (`apikey_...`). It matches whichever identity the usage is attributed to. Adding an empty entry, `api_key_ids[]=`, also matches usage that no API key authenticated. When results are grouped with `group_by[]=api_key_id`, usage without a key shows a null `api_key_id`.

```
GET /v1/organizations/analytics/cost?starting_at=2026-03-01T00:00:00Z&api_key_ids[]=apikey_...&api_key_ids[]=&group_by[]=api_key_id
```